Researching target accounts, surfacing verified, enriched contact info and drafting personalized outreach are three jobs that can be done entirely in Claude, according to a plugin listing in the Claude marketplace. The work relies on contact databases, enrichment providers and AI agents, and these belong to Clay, the product that the listing presents.